The Watch List is the part of the business-pulse report, in Anthropic's Small Business plugin, that has no numeric thresholds. Any escalation or complaint found in mail or Slack gets surfaced there. The skill's `thresholds.md` file treats severity as contextual, so the instruction is to surface the item and let the owner decide how serious it is.